The Moda plugin for Claude covers both advertising graphics and moving content. It can create Meta ads, social posts, carousels, images, and banners. It can also make animated posts, motion graphics, and video overlays. Moda's Claude marketplace listing names these as two separate groups within the work that a user can request once Moda is connected and a brand has been added.